**I spotted `anthropic-beta: oauth-2025-04-20` in traffic from the TypeScript SDK. I never set it. Must my hand-written curl calls send it as well?**

The SDK added it for you. Anthropic's Python and TypeScript SDKs attach `anthropic-beta: oauth-2025-04-20` when they authenticate with an OAuth token or a federation token.

For raw HTTP, you can begin without it: the curl example in Anthropic's docs calls `/v1/messages` with an OAuth token on `Authorization: Bearer` and no OAuth beta header. Treat the header as something to try if your raw call answers 401. In curl, that is one more line:

```sh
-H "anthropic-beta: oauth-2025-04-20"
```